**`succeeded` batch results can hold mismatched output**

A result type of `succeeded` in Claude API batch results isn't enough to show that structured output fits your JSON schema. Requests whose output failed to match are given that same type. To separate them from usable results, read the stop reason before parsing. On models later than Claude 5.5, such a request can show `schema_enforcement_failed` there.